**One consequence of a generous wait limit**

An application on the Claude Messages API can let a single wait last a long time, since `max_wait_seconds` accepts integers from `1` to `86400` and a wait with no limit set is unbounded. No request is open while the application leaves Claude's `wait` call unanswered. If that stretch outlasts the lifetime of the cache, the cache is lost. Developers who combine async tools with prompt caching should keep this in mind when holding a `wait` call.